**Briefing: recurring finance tasks and the Digits tool list**

*Subject.* Digits is a finance plugin in the Claude marketplace (claude.com/marketplace/plugins/digits). Its listing presents it as a way to track and analyze finances, and says that it makes a user's Digits financials available to Claude as a live data feed.

*The automation claim.* The listing states that users can configure Claude to automate recurring tasks, meaning work that comes around repeatedly. Three examples illustrate the claim:

- Weekly cash summaries are the one example that comes with a stated frequency.
- Burn rate alerts concern burn rate, the speed at which a business is spending its cash.
- Board-ready reports are reports in a state suitable for a company's board.

The user is the one who sets these tasks up, since the listing's wording is "configure Claude to automate recurring tasks."

*The listed tools.* Under the heading "Tools," the Digits listing names four operations that the plugin offers to Claude. They are `list_businesses`, `select_business`, `list_business_users` and `query_transactions`.

*How the two lists differ.* Cash summaries, burn rate alerts and board reports are examples of tasks that a user configures Claude to automate. They are not tool names. None of the four listed Digits tools is named after a summary, an alert or a report, and the four names refer instead to businesses, business users and transactions.